**Confirming that agency settings reach Claude Desktop (Claude for Government)**

After connecting Claude Desktop to Claude for Government, an administrator wants visible evidence that the agency's settings arrive in the app. Those settings are delivered at sign-in, so a short message that appears once the user has signed in provides the check. The message is created on the Config page by setting a Claude Desktop banner.